A 403 response from HubSpot's social endpoints is the signal for Claude to tell the user that campaign staging needs Marketing Hub Professional, that their current plan doesn't include it, and to offer a scheduling CSV as an alternative. Where the plan level is unclear, Claude can look it up by calling `GET /crm/v3/objects/companies?limit=1` and reading the account's `subscriptionType`. Both instructions make up the tier check in the HubSpot staging reference of canva-creator, a skill in Anthropic's small-business plugin.